"Claude is down," a marketing intern named Leila announces in her team's chat after seeing a message that Claude could not respond "due to unexpected capacity constraints." Her manager is about to tell everyone to give up on it for the day.

That would overstate the problem. Claude capacity constraints are not outages. When this message appears, the system is functioning normally but is managing high demand across all users. These constraints are temporary, and they typically resolve as demand patterns shift throughout the day. The recommended response is to try again in a few minutes. Leila corrects her post, tells the team that Claude is busy rather than down, spends a few minutes on her spreadsheet, and then resends her request for the campaign headlines.